HIPAA readiness, Anthropic's arrangement for protected health information (PHI), counts Claude in Microsoft Foundry as an eligible service when the customer meets its prerequisites. Every customer needs a Business Associate Agreement (BAA) with Anthropic and the HIPAA configuration enabled on the Azure subscription. Deployments hosted on Azure need a third item, which is a BAA with Microsoft.